**Avoiding name collisions with custom tools**

A custom tool you define might be called `screenshot`, the same name as one of Claude's desktop actions, so `name` alone doesn't tell the two calls apart. Later toolset versions can also bring new members. The desktop action is recognizable by an extra field:

```json
{"type": "tool_use", "id": "toolu_...", "name": "screenshot", "toolset_name": "computer", "input": {}}
```

Applications handling the Claude API computer use toolset `computer_toolset_20260801` should therefore route each call by the pair (`toolset_name`, `name`).